A front-end developer is building an intake form for an insurance broker, and her dropdown shows every option ever defined for a field, including ones that don't apply to the kind of record being entered. She took the values from the Salesforce describe call, `GET /sobjects/{type}/describe`. According to the salesforce-api skill in Anthropic's claude-tag-plugins repository, describe gives the unscoped union of picklist values, meaning the dropdown choices without any narrowing by record type.

To get the values scoped to one record type, she should call this Salesforce REST API endpoint:

```
GET /ui-api/object-info/{type}/picklist-values/{recordTypeId}
```

`{type}` is the object name and `{recordTypeId}` identifies the record type. The ID `012000000000000AAA` is the master record type, so a request for cases under it reads `GET /ui-api/object-info/Case/picklist-values/012000000000000AAA`.